Some tasks call for Claude to answer strictly from documents supplied in the prompt. The way to ask for that is an explicit instruction: draw on the provided material alone and leave general knowledge out. Limiting Claude's inputs in this manner helps cut down on false or context-contradicting statements, known as hallucinations, and the technique is named external knowledge restriction.